**Q: What kinds of analytics questions can Subtotal: For Brands handle?**

The Subtotal: For Brands plugin lets you ask Claude about five subjects: purchases, items, brands, retailers and connections. Its listing in the Claude marketplace gives these examples of what to ask for:

- top products
- spend by retailer
- monthly trends
- average order value
- repeat buyers

Questions are asked in plain English, with no SQL to write and no report to export. The answers draw on the verified retail purchases that customers share with your brand through Subtotal, and the listing says that each answer is scoped to your own team's data and access settings.